**Our connector has a Verified listing. I added a second domain to `frameDomains` and deployed, but the new iframe doesn't show the site. Doesn't Verified mean we can embed anything we declare?**

It doesn't. For a directory connector with a Verified listing in the Connectors Directory, an MCP App's embedded site loads only when the listing allows that site's origin, and the listing has to allow each origin.

Declaring an origin in `_meta.ui.csp.frameDomains` covers your server's side. A newly declared origin can't load in Claude until the listing allows it as well. While the origin is blocked, the view still opens, the `<iframe>` doesn't show the site, and Claude displays no message, so have the view show a fallback for that case.